**Q: So I was skimming the Zoom plugin's Windows captions sample, and I figured it prints the transcript piece by piece as people talk, partial results included. Is that how it works?**

No, partial and streaming messages are skipped. The Windows Meeting SDK captions example in the Zoom plugin (anthropics/knowledge-work-plugins repository) processes only complete live transcription messages. Two handlers receive transcription text: `onOriginalLanguageMsgReceived` for the original, untranslated message and `onLiveTranscriptionMsgInfoReceived` for the translated transcription message. Before reading any text, each one checks that `messageInfo->GetMessageOperationType()` equals `SDK_LiveTranscription_OperationType_Complete`. A message with any other operation type produces no output. The check in `onOriginalLanguageMsgReceived` looks like this:

```cpp
// Only process complete messages (not partial/streaming)
if (messageInfo->GetMessageOperationType() == SDK_LiveTranscription_OperationType_Complete) {
    const zchar_t* content = messageInfo->GetMessageContent();
    // ...
}
```